**Question:** I like the idea of Claude in Chrome filling forms and answering email, but I want to look things over before anything goes out. Is that possible?

**Answer:** Write the review step into your prompt. For a form, tell Claude where to stop:

```
Fill out this vendor application using information from our company info document. Pause before submitting for my review
```

For email, ask for drafts only:

```
For unread emails tagged "needs response": draft replies maintaining my usual tone. Don't send, just stage them for my review. Note which ones need more context from me.
```

Both prompts ask Claude to do the preparation in your browser and leave the consequential step, submitting or sending, until you have checked the work.